**`bearerTokenType` and `scopes` in `inferenceIdpOidc`**

`bearerTokenType` and `scopes` are fields added to `inferenceIdpOidc`, the Claude Code setting for company-account sign-in to an LLM gateway (v2.1.347 or later), when the gateway needs an access token. Without that change, Claude Code sends the gateway an ID token in the `Authorization: Bearer` header. Switching to an access token also requires work on the gateway side: it has to check each token for its own audience.